**An upper bound on calls in the tool search loop**

Five calls to Claude is the most that one conversation makes by default in the Python example of "Tool search with embeddings," the Claude Cookbook recipe from November 24, 2025. The loop can finish earlier, when a response's stop reason is `"end_turn"`, but it cannot run past the cap. The bound comes from the loop statement:

```python
for turn in range(max_turns):
```

A caller who needs a different limit passes another value for `max_turns`, the second parameter of `run_tool_search_conversation(user_message, max_turns=5)`.